The Claude API and Claude Models on Google Cloud (Google managed) report an unmet Claude Opus 5.6 data retention requirement with different status codes. Claude Opus 5.6 requires 30-day retention unless the organization is eligible for zero data retention (ZDR). On the Claude API, a request that falls short gets a 400 error. On the Google managed offering, requests get a 403 error until data sharing is turned on. A Google Cloud project that has been approved to use the model with ZDR is exempt from that step.